A backend engineer at a logistics firm has written a small description file for his Model Context Protocol (MCP) server. He invented the fields himself, and he has no idea where a client would look for it.

His problem maps onto the charter of the MCP Server Card Working Group, which is tasked with defining three things. The first is what constitutes an MCP Server Card. The second is the standardized document format that a Server Card must follow, which addresses his invented fields. The third is how clients discover the Server Card for a given server, which addresses his question about where clients should look. These are goals the group is chartered to define, so his homemade file should not be mistaken for the standard format.